Two services at a logistics company talk to Claude Fable 5.2. The dispatcher chat lets the Claude API retry declined requests through the `fallbacks` field, which is server-side fallback. The warehouse assistant uses client-side fallback, where the switch to another model is handled on the client. A new engineer assumes that only one of them remembers which model took over, and he starts writing a shared lookup table of conversations and models.

He can drop the table, because both approaches keep later turns on the model that answered the refused request. They differ in mechanism. Server-side fallback relies on sticky routing, while client-side fallback relies on its fallback state. Suppose Claude Fable 5.2 declines a turn and `claude-opus-5`, one of its permitted fallback models, replies. In the dispatcher chat, sticky routing holds the following turns on Claude Opus 5. In the warehouse assistant, fallback state does that job.